**Semgrep Guardian**

Semgrep Guardian is a plugin listed in the Claude marketplace on claude.com. According to its listing, it scans agent-generated code, meaning code written by an AI agent, for security vulnerabilities. The description there reads: "Semgrep Guardian: Scans agent-generated code for security vulnerabilities." The marketplace entry, found at claude.com/marketplace/plugins/semgrep-guardian, carries the label "Anthropic verified."